Changing one commercial rate after setup does not require repeating the whole onboarding in Claude for Manufacturing. The plugin compares the current state of that rate with the new value, asks for a yes, and then rewrites just that line in the rates file before saving the plant's rates page again. Removing rates works under the same approval: the named ones return to "not set". A plant triggers the first by saying "update our labour rate", which re-runs `onboarding` step 10 for that rate only, and the second by saying "clear our rates".